The Found part of the post-baseline check-in in Anthropic's single agent loop kit reports what happened when the unchanged multi-agent system was run on the eval. It gives the score, and the latency, model calls and tokens per task. It sets the tokens the baseline run used against the estimate that was given before the run. Every failing task is listed as well, each with its cause taken from the trace and stated in one line.